**What an email agent action can already call**

Apart from UI state, an action handler in the anthropics/claude-agent-sdk-demos email agent has several TypeScript helpers available. It sends mail with `sendEmail(params)`, gets structured output from an agent call with `callAgent(options)`, and reaches the email API through `emailAPI`. It adds messages with `addUserMessage(content)` and `addAssistantMessage(content)`, raises a notification with `notify(message)`, and logs with `log(message, data?)`, where `data` is optional. These helpers are among the existing members of `ActionContext`, the interface that the UI state and components design extends.